An on-call site reliability engineer hears that coding agents will let her company ship far more changes, and she asks what that does to her pager. Rodrigue Schäfer, Vice President of Platform at Delivery Hero, addressed this in the Claude customer story. His view was that as agentic engineering accelerates the development phase, the constraint shifts downstream, toward production. He put it as arithmetic: "If you churn out five times more changes to your production environment, you will have five times more incidents if the change failure rate remains at the same level." The condition matters. The fivefold rise in incidents follows only if the share of changes that fail stays constant. More changes at an unchanged failure rate produce proportionally more incidents.